A container image published by a wine-subscription startup turns out to include the secret that its Claude reporting job uses. The developer who spots it searches recent events, sees nothing suspicious, and considers closing the ticket as harmless.

For a leaked Compliance Access Key or Admin API key, Claude's Compliance API calls for three actions:

1. Delete the key immediately. Deletion takes effect on the next request.
2. Audit the Activity Feed, the organization's event record, for `compliance_api_accessed` activities by the compromised key.
3. Rotate any downstream credentials that the leaked key could reach.

The empty search is not grounds for skipping a step. Some Compliance API calls leave no activity in the Activity Feed, including calls that succeed, so finding no `compliance_api_accessed` entry does not show that the key went unused.